A developer-experience engineer updates his team to Claude Code 2.1.142 and gets three questions. One teammate wants fast mode to stay on the model it used before, one has a single-skill plugin, and one hit an error in a startup hook.

In 2.1.142, fast mode switched to Opus 4.7 by default, where it previously used Opus 4.6. This setting pins fast mode to Opus 4.6:

```bash
CLAUDE_CODE_OPUS_4_6_FAST_MODE_OVERRIDE=1
```

The plugin needs no restructuring: one with a root-level `SKILL.md` and no `skills/` subdirectory is surfaced as a skill.

The error comes from the hook's type. Configuring a prompt- or agent-type hook for `SessionStart`, `Setup` or `SubagentStart` shows a clear "use a command-type hook instead" error, so the teammate should switch that hook to the command type.